While tidying up old credentials, a developer of a fitness-class scheduling app runs `ant auth logout`. She keeps working in the same window and assumes that the `ant` CLI still talks to her team's self-hosted Claude Managed Agents server, because she activated the `cma-server` profile earlier.

After `ant auth logout`, commands stop using the active profile. If `ANTHROPIC_BASE_URL` isn't set, her next request can go to `api.anthropic.com`, carrying any key, secret or data in it.

Two habits cover this. First, she sets the variable to the URL that `cma-server-admin login` used, in a terminal where neither Claude Code nor `docker compose` runs:

```bash
export ANTHROPIC_BASE_URL=https://cma.example.com
```

Second, she passes `--profile cma-server` to use her login with `ant` commands. The exception is `ant beta:worker`, whose commands ignore `--profile` and reach the server through the variable.